Asked for examples of past work, a product counsel at a logistics software firm starts gathering product requirement documents (PRDs) written by her product managers. Those are the wrong files.

Part 4 of the cold-start-interview skill, which sets up the product-legal plugin in Anthropic's claude-for-legal repository, has Claude ask to read ten of the user's recent launch reviews as seed documents. These are counsel's own documents, the ones saying "here's what I'm worried about" or "this is fine, ship it," and explicitly not PRDs. The skill learns risk calibration from where counsel blocked and where counsel waved a launch through.

How Claude gets them depends on her setup. If Jira, Linear or Asana is connected, Claude queries for tickets with legal review comments or a "legal review" status and pulls the last 10-15. Otherwise, she points Claude to a folder or a few documents.